**The `include_archived` parameter of List Federation Issuers**

`include_archived` is an optional boolean query parameter of the Claude API's beta List Federation Issuers endpoint, `GET /v1/organizations/federation_issuers`. It controls whether archived federation issuers appear in the list. The default is false, so a request that omits it excludes archived issuers. Setting it to true brings them in:

```
GET /v1/organizations/federation_issuers?include_archived=true
```

The call requires an OAuth access token with the `org:admin` scope; Admin API keys are not accepted.